Petr registered an OAuth client for his invoicing service and wants Anthropic to hold it for the connector he is submitting to the Claude Connectors Directory. His customers connect at different addresses, and he hasn't yet decided how to describe those.

To have Anthropic hold the client, he enters its client ID and secret in the Authentication step of the developer portal at claude.ai/directory/manage. What he picked earlier in the Connection step, under **Users connect to different URLs**, limits his options:

* With **URL pattern**, Anthropic-held client credentials can't be used.
* With **Multiple URLs**, a custom connection can't be used.

Since Petr wants Anthropic-held credentials, **URL pattern** is ruled out. Either URL option also means the listing can be published only once it has the **Verified** label.